The planning board at a comic-publishing platform holds four cards, all tagged "Claude admin," and the developer assumes that one endpoint family covers them. Claude Platform has a separate API for each.

- "Are our programmers adopting Claude Code?" goes to the Claude Code Analytics API, which monitors developer productivity and Claude Code adoption.
- "Cap the staging workspace's throughput" goes to the Rate Limits API, which reads the limits configured for the organization and its workspaces and sets workspace rate limits.
- "Hear about enforcement actions on our user profiles" goes to organization webhooks, where you register endpoints for those events.
- "Look back at what happened in the organization" goes to the Compliance API, which retrieves audit and activity data.

The last card needs a credential check, because a Console Admin API key reaches only part of the Compliance API.